Setting `oauth_scope` to `workspace:manage_tunnels` on a Workload Identity Federation rule lets the minted access token use Claude Platform's MCP tunnels API. The permitted operations are:

- Tunnels: create, list, get, and archive
- CA certificates: register and archive
- Tunnel token: reveal and rotate

When a federation rule is created from the create-tunnel modal window in the Claude Console, the modal locks this scope.